Transcripts of an agent's sessions stay stored until you delete them, since sessions are stateful resources in Claude Managed Agents (beta). As for zero data retention, known as ZDR, the feature is classed as not eligible. Only self-hosted Managed Agents under Legacy ZDR fall outside that classification.